# Briefing: Reading the `supported` Flags in `anthropic_models`

The Anthropic Terraform provider is in public beta. Its `anthropic_models` data source describes each model's capabilities through nested objects under `items.capabilities`, and many of these contain a read-only Boolean named `supported`. Three of the flags need care in interpretation.

**Server tool flags cover at least one version.** Both `items.capabilities.server_tools.code_execution` and `items.capabilities.server_tools.web_search` contain a `supported` Boolean. The value is true as soon as the model supports one version of the code execution tool or the web search tool, respectively. Support for every version of the tool is not implied.

**The thinking object answers two questions.** `items.capabilities.thinking` has a pair of read-only attributes. Its `supported` Boolean states whether the model supports the thinking capability, and its `types` attribute gives the supported thinking type configurations. To learn whether a model supports thinking, read `thinking.supported`.

**The `disabled` flag is about turning thinking off.** `items.capabilities.thinking.types.disabled` reports whether a model accepts thinking with type 'disabled', which means thinking is off. Three rules apply to it:

1. It is false exactly when the model answers a request sending 'disabled' with a 400.
2. It is true on a model that has no thinking support, so a true value is not evidence that the model can think.
3. A request that sends 'disabled' may still be rejected on other grounds, for instance an effort level that the model does not allow with thinking off.